Building an analytics chart in a Claude conversation, then exploring its trends and changing parameters interactively, is possible through one of the interactive connectors Anthropic announced on January 26, 2026. An interactive connector is a tool that opens inside the chat by way of MCP Apps. Anthropic says this one helps users uncover hidden insights, and the tool it connects to is Amplitude.